# Questions and answers: what went wrong with MCP `2025-11-25` tasks

SEP-2663, the Model Context Protocol (MCP) Tasks Extension proposal created on 2026-04-27, lists the problems that implementers met in the experimental tasks feature of the `2025-11-25` specification. It is a Final, historical record, and the current specification and changelog govern today's requirements.

**Why couldn't a client request a task on every call?**
A client expressed support by passing a `task` parameter, but it MUST NOT include that parameter for a method or tool without task support. Support was split between method-level capabilities such as `tasks.requests.tools.call` and the per-tool field `execution.taskSupport`. The client had to prime its state with `tools/list` first. The proposal calls this handshake fragile, confusing, implicit, and easy to get wrong.

**What made `tasks/result` a trap?**
After `input_required`, the client had to call it early to supply the SSE stream that the server used for elicitation or sampling requests. The call then blocked until the operation completed, which required long-lived persistent connections and conflicts with the ban on unsolicited server-to-client requests in SEP-2260.

**When is `tasks/list` unsafe?**
It is unsafe whenever a server cannot bind tasks to an authorization context. That binding, left to each server's permission model, keeps clients from cancelling or reading tasks they should not access. Without it, only the task ID protects a task.

**Could a session or the task IDs define the list?**
Neither works. SEP-2567 removes sessions from MCP. Unguessable task IDs can be recognized individually, but linking two unrelated ones to a single caller is not reliable without extra state.